**`STANDBY_POOL_SIZE` and `/api/pool`**

`STANDBY_POOL_SIZE` is a setting in the `agent-config` ConfigMap of the Claude Agent SDK Kubernetes hosting cookbook. It controls how many warm standby pods the gateway keeps ready for new sessions to claim. The gateway reports the pool's current state at its `/api/pool` endpoint, which accepts any valid tenant token. With the gateway forwarded to `localhost:8080` and the demo tenant token in `$ALICE_TOKEN`, the call is:

```bash
curl http://localhost:8080/api/pool -H "Authorization: Bearer $ALICE_TOKEN"
```